**Q: We pinned our SDK a while ago and let its runner serve our Claude Managed Agents custom tools. Can I just switch a tool to `always_ask` on the agent?**

Upgrade first. Before you set `permission_policy` to `auto` or `always_ask` on a custom tool that the SDKs' session tool runner or environment worker serves, move to the latest SDK. An older release can run every call it receives, even one that was denied.

The latest SDK holds a call whose `evaluated_permission` is `ask` until your code sends the `user.tool_confirmation` for it, so your code still makes the allow or deny decision. The types for the new permission fields also need that latest release, which is a second reason to update before changing the policy.